Approving a member's request for a higher limit, setting a per-user override and deleting one are all `POST` or `DELETE` calls in Claude Enterprise's Spend Limits API, so they need a key carrying `write:spend_limits`. Reading limits or listing requests uses `GET`, which calls for `read:spend_limits`. A tool that lists pending requests and then approves them therefore needs both scopes. The credential is an Enterprise Admin API key, and the person to ask for one is the primary owner, who creates it in claude.ai and picks the scopes.